Three tiers, `[settled]`, `[verify]` and `[verify-pinpoint]`, replace a single catch-all "verify" label for citations that come from Claude's model knowledge. They sit inside a wider rule that each citation in an AI impact assessment, whether to regulatory text, a delegated act, guidance or a standard, must show its origin. The instruction comes from aia-generation, the impact assessment skill of the ai-governance-legal plugin in Anthropic's claude-for-legal repository.